**Is `histchars=` missing a value?**

*This is the line I was given for a local worker on our self-hosted Claude Managed Agents server. The first assignment looks like a typo, and I nearly deleted it.*

```bash
histchars= HISTFILE=/dev/null INPUTRC="$HOME/.config/cma/worker.inputrc" \
  ant beta:worker poll --workdir "$HOME/cma-workspace"
```

Leave it in, since the empty value is deliberate. With `histchars=` set to nothing, the shell behind the worker's `bash` tool stops treating `!` as a reference to its command history.

The other two assignments configure the same shell. `HISTFILE=/dev/null` means that it neither reads nor writes a history file. `INPUTRC` names a file that turns off completion, which would otherwise consume tab characters. All three serve one purpose: the shell runs each command exactly as the agent wrote it.